# Questions about timing and uncertainty in IP allowlist writes

These answers concern the Claude Admin API's IP allowlist endpoints, in beta under the header `admin-ip-allowlist-2026-10-22`.

**My write timed out. Did it save?**
It might have. A timeout, a 503 or an automatic retry can each hide an earlier attempt that was saved. A 503 means the list couldn't be read or saved, or the save couldn't be confirmed. Give it a few seconds, call `GET /v1/organizations/ip_allowlist`, and decide from the result. A request that was refused outright saved nothing.

**Is sending the same write twice harmful?**
If the first one was saved and nothing else has changed the list, the repeat changes nothing.

**I added a range and the allowlist endpoints answer from it. Can I drop the old range?**
Not yet. These endpoints pick up a change within seconds, so their success doesn't show that your applications are covered. Keep both ranges, wait about 15 minutes, and confirm that the apps and traffic work from the new range. Move the traffic after that. Remove the old range last, using a request from an address that remains on the list.

**Do edits matter while the allowlist is off?**
Yes, with a delay. Whatever list is stored applies once someone turns the allowlist on. While it is off, a stolen credential can alter the list from any address, so review every range before enabling it.

**I removed a range that was still needed. How do I restore it?**
The people who manage the allowlist can use the settings page, if they can reach it. A credential that can replace the list can also fix it from an address that is still listed. When neither is possible, contact Anthropic support at https://support.claude.com.